**Worked example: reading a `usage` object from the Claude Messages API**

Anthropic's API bills and rate-limits by token counts, and a Messages API response reports those counts in `usage`. This excerpt uses illustrative values:

```json
{
  "input_tokens": 300,
  "cache_creation_input_tokens": 1200,
  "cache_read_input_tokens": 8000,
  "output_tokens": 950,
  "output_tokens_details": {"thinking_tokens": 600},
  "server_tool_use": {"web_fetch_requests": 1, "web_search_requests": 2}
}
```

**How large was the input?** The 300 in `input_tokens` is only one part. Total input is `input_tokens` plus `cache_creation_input_tokens` plus `cache_read_input_tokens`, so this request had 300 + 1,200 + 8,000 = 9,500 input tokens.

**How much output was reasoning?** `thinking_tokens` counts the output tokens that the model generated as internal reasoning, and it includes the tokens that delimit thinking blocks. Here that is 600. The number describes the raw reasoning, so the summarized thinking text in the response body may be shorter. It can also be a few tokens away from the model's exact generation count. Its default and its minimum are both 0.

**How much output was something else?** `thinking_tokens` never exceeds `output_tokens`, and the difference approximates the non-reasoning output: 950 − 600 gives about 350 tokens.

**Which server tools ran?** `server_tool_use` shows two web search tool requests and one web fetch tool request. Each counter defaults to 0, and the whole `ServerToolUsage` object can be null.

None of these token counts maps one-to-one onto the visible text. The API converts the request into a format suited to the model and parses the model's output before returning it. Even an empty string response from Claude has a non-zero `output_tokens`.